A QA tester has found a Vuetify dialog that misbehaves. She wants to save the offending code, build a demo that colleagues can open, share it by a short address and report the problem, all through her AI assistant.

Vuetify MCP, the official hosted Model Context Protocol server for Vuetify, has tools for each part. `create_vuetify_bin` makes a Vuetify Bin, `create_vuetify_playground` makes a Playground demo, and `create_vuetify_link` makes a vtfy.link short URL. To look up existing items there are `get_all_bins`, `get_all_links` and `get_all_playgrounds`, plus `get_bin` and `get_playground` for a single one. The server also has `create_bug_report`. One condition applies to her plan: creating or updating bins, Playground demos and vtfy.link short URLs uses Vuetify One OAuth, not a pasted API key, so she needs to authorize that way first.